**Administrative and user profile additions in Anthropic C# SDK 12.45.0**

Version 12.45.0 of the Anthropic C# SDK came out on 2026-09-01. It added support for organization compliance settings in the Admin API and for pagination on the endpoints that list organization rate limits. User profiles gained the field `external_user_onboarded_at`, and the user profile list became sortable by name with this parameter:

```text
order_by=name
```